**Where a zero-exception rule goes in Claude Code**

Some rules can't tolerate "almost always": never reading `.env`, always formatting after an edit, leaving the migrations folder alone. Such rules should not be left to Claude's judgment, so they belong in configuration that the Claude Code harness enforces, meaning a hook, a deny rule or a managed setting. A rule that has many legitimate exceptions is different. `Prefer named exports` is one, and its home remains `CLAUDE.md`, whose contents Claude treats as guidelines and may judge inapplicable in a given case.